Hugo's chats arrived on his new Mac from a zip file, yet his memory and project files didn't. The last screen said **Memory and project files weren’t imported**.

In Claude Desktop on third-party (3P), he imports the same zip again. On the **Review** step he clicks **Import**, even if it shows **Nothing new to import**, and then clicks **Import as my own** when the app asks. The same steps apply when only sessions arrived, or when the screen shows **Memory, project files, designs, and slide decks weren’t imported** or **Memory, project files, and artifacts weren’t imported**.

If the app never asks, or Hugo can't click **Continue** on the step before **Review**, he updates both devices to Claude Desktop 4.23118.0 or later and exports again.